Festivals come and go, and an events company uses a separate workspace in its Slack Enterprise Grid for each one. Its developer sketches a lifecycle script with a "register workspace with Claude" step before the festival and an "unregister" step after it.

Only the first step maps to the Claude Tag API, a beta for Claude Enterprise organizations only, and it does so indirectly. For a workspace that the company owns but that isn't set up (Claude Tag holds no settings record for it), the first Set Up Slack Channel request for a channel in that workspace sets up the workspace too. That request requires Slack's own workspace and channel IDs. Claude's first use in the workspace has the same effect. No other endpoint sets up a workspace.

The teardown step has no counterpart, because no Claude Tag API endpoint removes a workspace.